# Troubleshooting the Anthropic SDK for Python

These entries cover setup problems in Python programs that call the Claude API with the Anthropic SDK for Python.

## The line `from anthropic import Anthropic` cannot find the package

Check that the SDK is installed in the environment running the program. Its PyPI name is `anthropic`, and the command is:

```sh
pip install anthropic
```

## The client was created with no arguments and has no API key

Writing `Anthropic()` without `api_key` is valid, because the client falls back to a default: the environment variable `ANTHROPIC_API_KEY`. Confirm that the variable has exactly that name and is set for the process. The short form and the explicit form draw on the same variable:

```python
import os
from anthropic import Anthropic

client = Anthropic()
client = Anthropic(api_key=os.environ.get("ANTHROPIC_API_KEY"))
```

## It is unclear what to pass as `messages`

Compare the argument with the expected shape. `client.messages.create()` takes `messages` as a list, and the items are dictionaries holding `role` and `content`. Even a single greeting goes inside a list:

```python
message = client.messages.create(
    max_tokens=1024,
    messages=[{"role": "user", "content": "Hello, Claude"}],
    model="claude-opus-5-6",
)
```

## The code was written for a `0.x` release

Developers moving from a `0.x` version have a dedicated v1 migration guide. Look for `MIGRATION.md` in the anthropics/anthropic-sdk-python repository and review the existing code against it.